**Showing the model name in yellow on Windows**

Marketing staff at Jorge's company switch models often, and he wants the current model's name in color above the message box. He administers Claude Desktop on third-party (3P) on Windows.

A status line fits: Claude Desktop 4.4212.0 or later runs the program named in `sessionStatusLine`, passes it one line of JSON, and shows the first line it prints. In a `.ps1` script, which runs in Windows PowerShell, he writes:

```powershell
[Console]::OutputEncoding = New-Object Text.UTF8Encoding $false
$line = [Console]::In.ReadLine()
$session = $line | ConvertFrom-Json
$esc = [char]27
$yellow = $esc + '[33m'
$reset = $esc + '[0m'
Write-Output ($yellow + $session.model.display_name + $reset)
```

`ReadLine()` reads the session data and `ConvertFrom-Json` parses it. ANSI color codes are built from `[char]27`: `[33m` gives yellow and `[0m` returns to gray. Because `model` is left out when it has no value, Jorge also handles that case.